Three scopes call for three different limits on Claude Platform. If the worry is the length of one reply, the control is `max_tokens`. If the worry is the total spend of one Claude Managed Agents session, the control is a session budget, whose amount is written in cents, so "500" means $5. For a last line of defense beneath those two, whichever of them a workload uses, set a workspace spend limit.